# FAQ: Surprising Numbers in the Per-User Cost Report

The answers below concern the legacy endpoint `GET /v1/organizations/analytics/user_cost_report`, available on a Claude Enterprise plan with an API key that has the `read:analytics` scope. The `product` field mentioned here is filled by `group_by[]=product`.

**An active member shows nothing under `chat` or `cowork`. Where did the cost go?**
Check for `chat_cowork_unified`. That value stands for Chat and Cowork unified, meaning Cowork's features inside claude.ai chat. When a member has it turned on, their chat and Cowork usage is reported there in place of the two separate values.

**Can I pass `chat_cowork_unified` in `products[]`?**
Only where Chat and Cowork unified is available. Elsewhere it is not accepted as a filter.

**Does `claude_meetings` capture everything Claude Meetings costs?**
No. The value covers work that Claude Meetings runs for the organization rather than for a user account. When Claude uses a member's connectors in a meeting, or similar, the usage is that member's own and is not labeled `claude_meetings`.

**Could `claude_code` include something other than coding sessions?**
Yes. Part of the organization-level Claude Meetings work is reported under `claude_code`, including work done before the organization's reports began to show `claude_meetings`.

**Why is `requests` null on every row?**
The call grouped by `cost_type` or `token_type`. A request count cannot be attributed per component, so take it from the ungrouped response. Otherwise the field is the number of API requests in the row's scope.

**Some rows have `product: null` and a `requests` number. What is being counted?**
If they are sandbox or code-execution events, which surface with a null product, the number counts execution spans rather than HTTP requests.